By default, Claude Code reads at most 30000 characters of a bash command's output back into the result. That allowance can be raised as far as 150000 characters through the environment variable `BASH_MAX_OUTPUT_LENGTH`. When changing the variable seems to do nothing, check for the `bashOutputMaxChars` setting, because once that setting is set the variable is disregarded.